When a customer reports slow home internet, a regional provider's support agent runs a line test, thinks about the reading, and only then picks the next check. A developer proposes moving these checks into scripts to cut costs.

The feature in question is programmatic tool calling on the Claude API, where Claude calls tools from code in a code execution container (`code_execution_20260120` or later). This workload is a weak fit. Each call depends on Claude reasoning over the previous result, so a script cannot skip the model round trip.

A similar pattern has been measured. Anthropic's internal evaluation on a production Claude model used τ²-bench, which covers airline, retail and telecom domains with one or two sequential tool calls per turn. Programmatic tool calling left scores unchanged there and cost roughly 8 percent more. Regular direct tool calls are the better choice for this agent.